**Where's the download button for the chart Claude Cowork made? I figured I'd have to save each file out of the chat.**

There's nothing to download. Claude Cowork saves the charts, summaries and slide decks that it creates directly to your working folder on your computer, with no extra steps. Look in that folder for the finished files.

You can also say where the output should go when you describe the task. A prompt for a board-meeting analysis might end with "Save the chart and a summary to my desktop folder," and a follow-up request for a PowerPoint slide might say "Save it to my board-prep folder." Stating the deliverable and its location is part of a good brief for Claude Cowork.